To retrieve user profiles with AWS credentials, set `AWS_REGION`, `AWS_ACCESS_KEY_ID`, `AWS_SECRET_ACCESS_KEY`, `AWS_SESSION_TOKEN` and `ANTHROPIC_AWS_WORKSPACE_ID`, then run the command below. The region appears both in the host name and in the `--aws-sigv4` value.

```bash
curl https://aws-external-anthropic.$AWS_REGION.api.aws/v1/user_profiles \
    -H 'anthropic-version: 2026-10-21' \
    --aws-sigv4 "aws:amz:$AWS_REGION:aws-external-anthropic" \
    --user "$AWS_ACCESS_KEY_ID:$AWS_SECRET_ACCESS_KEY" \
    -H "x-amz-security-token: $AWS_SESSION_TOKEN" \
    -H "anthropic-workspace-id: $ANTHROPIC_AWS_WORKSPACE_ID"
```

This is the Claude Platform on AWS form of List User Profiles, a beta endpoint of the Claude API.